**Can't tell whether the limits are enough?**

A developer may be unable to say whether a Claude offering limits instructions or output reliably enough to be non-promptable. The step to take is a conversation with the Anthropic account team ahead of go-live, covering the input customers can provide, the results they're shown, and the way the product enforces its limit. While the question is open, the offering is handled as though both sides were open-ended, which means as promptable.